**The `hasattr(content, "citations") and content.citations` check**

This condition, used in the Claude Cookbook's Python code for the Claude API citations feature, guards the step that processes a text block's citations. It passes only when the block has a `citations` attribute and that attribute is non-empty. The guard is needed because enabling citations on a document does not mean that every text block in the response carries one. Blocks that fail the check still reach the output, as plain text with no markers.

```python
formatted_text = ""
for content in response.content:
    if content.type == "text":
        text = content.text
        if hasattr(content, "citations") and content.citations:
            text += f" [{len(content.citations)} citation(s)]"
        formatted_text += text
```